Look at the scope list to tell which alternative name applies to a Claude Enterprise admin key. An Enterprise Admin API key limited to Compliance API scopes is also called a Compliance Access Key. One whose sole scope is `read:analytics` goes by Analytics API key. Because each name depends on the key holding only those scopes, a key that combines Compliance API scopes with `read:analytics` matches neither description.